For a year, a gym chain's chat assistant has run on the Messages API, where it calls two functions that the team wrote: one lists open classes and one reserves a spot. The team is moving to agent sessions and wonders whether it must script the order of those calls by hand.

Claude Managed Agents (beta) offers custom tools for this purpose. They are analogous to user-defined client tools in the Messages API, so the division of labor is familiar. The team specifies which operations exist and what each returns, and Claude, here `claude-sonnet-5-6`, determines when to call them and how. Each operation becomes an entry in the agent's `tools` list with `"type": "custom"`, a `name`, a `description`, and an `input_schema`. The gym's application still runs each operation and hands the result back to the session.